Anthropic's frontend-design skill, part of the Frontend Design plugin in claude-plugins-official, sets a minimum standard for every interface Claude builds and calls it a "quality floor." The floor has five parts: the design is responsive down to mobile, keyboard focus is visible, reduced motion is respected, the result is visually accessible, and the color palettes are harmonious. Claude is told to build to this floor without announcing it.